**`~/.claude/skills/bubbles/`: trying a message-style mod**

`~/.claude/skills/bubbles/` is an example directory for a Claude Code mod that styles messages in the Desktop app's Code tab (Claude Code v2.1.329 or later). It holds three files: `hooks/register.js` with the code, `.claude-plugin/plugin.json`, and `hooks/hooks.json`. After saving them, turn off any other mod that calls `$.theme.set`, since each call replaces the whole theme. Start a new local session in the Code tab and send a message to see the style. Moving the directory out of `~/.claude/skills/` and starting a new session takes the style off.